How much of a Python lab-notebook summarizer has to be rewritten when it moves from Claude Models on Google Cloud (Anthropic managed) to Claude Models on Google Cloud (Google managed)? Its maintainer fears touching every call, but the change centers on client creation. The old code is:

```python
from anthropic import AnthropicGoogleCloud

client = AnthropicGoogleCloud()
```

After `pip install -U "anthropic[vertex]"`, it becomes:

```python
from anthropic import AnthropicVertex

client = AnthropicVertex(project_id="MY_PROJECT_ID", region="global")
```

The new client is given a project ID and a region. Put your own ID in place of `MY_PROJECT_ID`; `"global"` selects the global endpoint. Messages API calls made with the client remain as written, with two exceptions: IDs of models earlier than Claude 4.6 take `@` before the snapshot date, and features that the Google managed offering doesn't support need to come out.